Mariana runs a small plant genetics group and has been using AI tools by trial and error, picking up tips from colleagues in the hallway. She wants something organized, and she needs to know the time cost before she commits.

Claude Academy offers a course for this purpose: AI Fluency for Scientists, currently in beta. It is a structured program that teaches scientists how to approach their work in an AI-fluent way. The course consists of 40 lessons and takes about 3 hours in total, so Mariana could finish it in an afternoon or spread it over a week.

One limit is worth knowing in advance. AI Fluency for Scientists (beta) offers no completion badge, so she will have no badge from it to show her department afterward.